**I'm not a developer, only someone with an idea that I've been working on with Claude. My impression is that Vercel is meant for people like me too. Have I got that right?**

Yes, going by Vercel's listing on the Claude Marketplace. It says the product is "built for everyone, from a person with an idea to a professional developer", so your end of that range is named explicitly. The listing also describes how the work is divided. You do the building with Claude, and Vercel takes on four things after that: deployment, security, governance, and global delivery. A professional developer gets the same split, with Claude used for building and Vercel handling the rest.